**`stop_details` across SDK languages**

`stop_details` is spelled `stopDetails` in the Java and PHP SDKs and `StopDetails` in the C# and Go SDKs. Under any spelling, it can name the refusal category when Claude Sonnet 5.6's safety classifiers decline a Messages API request. Those classifiers can refuse requests that your current model answers, so look for this stop reason first and read the content only afterward:

```json
{
  "stop_reason": "refusal"
}
```